On Monday, Fatima started an agent run for her architecture studio's planning tool. On Wednesday, a colleague edited the agent's definition. She now wants to know which definition the Monday run reports as its own.

The answer lies in how the beta Managed Agents Sessions API on the Claude platform defines a session's agent. `BetaManagedAgentsSessionAgent` is the resolved `agent` definition for a `session`, and it is a snapshot of the `agent` at `session` creation time. For Fatima, the snapshot dates from Monday, when the session was created, and Wednesday's edit came after that moment.

She retrieves the session itself to inspect it:

```
GET /v1/sessions/{session_id}
```

Changing the agent configuration of an existing session is handled by a different object, `BetaManagedAgentsSessionAgentUpdate`, which can update only `tools` and `mcp_servers`.